Availability for Claude Managed Agents is uniform in status: beta, for all models, on four platforms. Those platforms are the Claude API, Amazon Bedrock, Claude Platform on AWS, and Claude Models on Google Cloud (Anthropic managed). Matching status does not mean matching behavior, however. On the three platforms other than the Claude API, some features and session behavior differ from what the Claude API provides.